Suppose a Claude user has spent part of the week's usage on Fable models and part on other models. One kind of occasional offer for eligible plans returns only the Fable share of that weekly usage and leaves the remainder counted. On accounts with a five-hour limit, the same offer refills that limit completely, whichever models consumed it. This combination describes the Fable limit reset, one of Claude's three limit reset types.